**Is an explicit key mandatory in C#?**

Leaving both `ApiKey` and `AuthToken` unset does not necessarily break a C# program that calls Claude. What the Claude API demands is a credential, and it responds with a 401 error when there is none. The client in the Anthropic C# SDK is able to locate that credential elsewhere, namely from Workload Identity Federation or from a CLI sign-in.